**New here. To configure Claude Tag for our Slack workspace in Terraform, is `anthropic_workspace` the resource I want?**

That one is unrelated despite the name: `anthropic_workspace` manages a Claude Platform workspace. For a Slack workspace's Claude Tag settings, use `anthropic_beta_claude_tag_slack_workspace`.

Watch the identifiers, since the two Slack resources in the Anthropic Terraform provider expect different kinds:

- `anthropic_beta_claude_tag_slack_workspace` takes the Claude Tag ID, which starts with `slws_`, in `id`.
- `anthropic_beta_claude_tag_slack_channel` takes Slack's own workspace and channel IDs in `slack`.

Both depend on the Claude Tag API, a beta available only to Claude Enterprise organizations.